The final report of `/claude-api user-profiles`, the Claude API skill subcommand in Claude Code that adds user profile code to a repository, names a setting you need to act on. Until you turn that setting on, the generated code sends no user profile IDs, the `uprof_` identifiers that attribute Claude API requests to individual end customers.